Sam pipes a Claude Code runner's standard output into a small log-shipping program, and overnight that program crashes. In the morning the runner is still alive, but its usual status feed is silent. The runner belongs to a self-hosted environment, which executes cloud sessions inside the company's network and is in public beta on Team and Enterprise plans.

In this situation the runner logs `Nobody can read this process's stdout anymore`. Whatever read its stdout is gone, so the runner stops writing there for the rest of its run and keeps running.

While stderr is still open, that line and the runner's later status lines go to stderr. This includes `[runner:fatal]` lines, which normally appear on stdout. Sam should therefore read the runner's stderr to follow what it has done since the crash.